Users who want visual progress tracking for PR reviews, with the tracking comments known from v0.x, can turn it on with a single input in v1 of Claude Code Action. The solutions guide shows this in a workflow with the following trigger:

```yaml
name: Claude Auto Review with Tracking
on:
  pull_request:
    types: [opened, synchronize, ready_for_review, reopened]
```

The input that enables the comments is `track_progress: true`, set on the `anthropics/claude-code-action@v1` step.